# Configuration review: a Claude scheduled task that uses Microsoft 365

**Goal:** the user wants to approve every change that Claude makes through the Microsoft 365 connector, both in a scheduled task and in ordinary conversations.

**Setup as found:**

- Scheduled task that sends a status email: the mail tool is listed under **Always allowed**
- Conversation **Permission mode**: **Auto**
- Cowork: **Skip all approvals** under consideration
- Plan: Team

**Finding 1: a standing approval is in place.** The user selected **Allow for all scheduled runs** when Claude asked, so later runs can send mail without a prompt. Open the task, set it to **Manual**, and remove the approval under **Always allowed**. Every scheduled task has its own approval mode, so repeat the check for each task that uses Microsoft 365.

**Finding 2: Auto doesn't meet the goal.** In **Auto**, a **Needs approval** tool can run unprompted unless an automated check flags the action as risky, and the check can miss risky actions. Switch to **Manual**, which may read **Manually approve**. On iOS and Android the setting is behind **+**. Look at it before requesting changes, because new conversations can start in **Auto**.

**Finding 3: leave Skip all approvals unselected.** In Cowork that option removes the automated check too.

**Finding 4: use the narrow approval.** At a prompt, read the request and select **Allow once**. It approves that single change, and Claude asks again the next time.

**Plan note:** on Team and Enterprise plans, an Owner or Primary Owner can limit these choices. Claude can also still ask before a change on those plans, even in **Auto** or at **Always allow**. Such prompts are possible rather than certain, so they don't replace **Manual**.